`deployment_id` is the only path parameter of the Claude API's beta Run Deployment Now endpoint. Its type is string, and its value is the unique identifier of the deployment that should be run. It sits in the URL between `deployments` and `run`:

```
POST /v1/deployments/{deployment_id}/run
```

In a shell command the value is often supplied from a variable, as in `/v1/deployments/$DEPLOYMENT_ID/run`.